A review complaining that nobody answered is the outcome a business risks by ignoring work it can't take on, and in a small market a referral tends to come back. That reasoning belongs to Anthropic's Small Business plugin. In its made-up example, the owner says commercial kitchen refrigeration isn't something the business is certified for and points the prospect to Teri at Basin Cooling. With nobody to refer to, a brief decline still goes out, because it beats saying nothing. The pattern is the Out of scope reply in the speed-to-lead skill.